Processing files in Claude's server-side sandbox requires no setup by the developer, since seven Python libraries for that purpose are already installed. The set is pillow, pypdf, pdfplumber, python-docx, python-pptx, openpyxl and xlsxwriter. They come with the container of the code execution tool in the Claude API. A file library outside the pre-installed selection cannot be added while code runs, as the container has no internet access.